The models endpoint of the Claude API, called as `GET /v1/models`, lists the models that the calling organization can use.

```http
GET /v1/models
```

It is the check to run when a request fails with HTTP 404 and error type `not_found_error` about a model. That error looks the same for a model that doesn't exist and for one the organization cannot use, so comparing the requested ID against this list shows whether the ID is one the organization may send.